Picture a developer reviewing four findings in an agent built on the Claude API, on a model with preserved thinking (where replayed reasoning must match the conversation that produced it). The system prompt holds a timestamp that serves no one. A plugin arrives inline on the second request. The product depends on a compaction step. Users can trigger a reset that begins a fresh conversation. A preserved-thinking audit classes the timestamp and the plugin as accidental edits, and it classes the compaction and the user's reset as deliberate edits.